# Questions and answers: access, limits and permanence in the Claude Tag API

Claude Tag is Claude acting as a teammate in Slack, answering in a thread when someone mentions it. The Claude Tag API lets an organization's own systems change and audit its settings for Slack channels and workspaces.

**Who can call it?**
Only Claude Enterprise organizations. The API is in beta, and every request carries the `experimental-claude-tag-2026-10-21` beta header, which the SDK and the `ant` CLI add for you.

**Does every Claude Enterprise organization get every kind of request?**
No. If the organization has a restricted compliance configuration, of which zero data retention is one example, it is limited to two HTTP methods: `GET` and `DELETE`. It can't send requests with any other method.

**How does Claude get access to our tools?**
Through a Claude Tag Bundle, which is a named set of access to your tools. The API attaches a Bundle to a channel or a workspace. It can also change the Bundle's instructions, GitHub repositories, loaded plugins, service credentials, and allowed or blocked domains.

**Will any Bundle change go through?**
Not necessarily. Bundles have their own rules and limits, and the API accepts or refuses each Bundle change according to them. A script that edits Bundles should expect that a change can be refused.

**If we remove a channel from Claude Tag by mistake, can we reverse it?**
No. Removal has no undo, and it deletes the sessions and the memory that belong to the channel. Check the channel's identity before any script or person removes it.